The Playground plugin is a plugin kept at plugins/playground in Anthropic's claude-plugins-official GitHub repository. It creates interactive HTML playgrounds. A playground is a self-contained explorer delivered as a single file, and it lets a user do three things: configure something visually through controls, see a live preview of the result, and copy out a prompt.